**Capturing an ID in a script: will adding `--debug` break the variable?**

*My shell script stores a new agent's ID from `ant beta:agents create` in a variable. I assume that turning on debugging would dump HTTP text into it.*

That won't happen. The `ant` CLI writes its `--debug` trace of the HTTP request and response to stderr, not to standard output. Command substitution captures standard output, so the variable still holds just the ID. To keep the trace, redirect stderr to a file:

```bash
AGENT_ID=$(ant --debug beta:agents create \
  --name "My Agent" \
  --model '{id: claude-opus-5-6}' \
  --transform id --raw-output 2> trace.log)
```

Here `--transform id` picks out the ID field, and `--raw-output` removes its JSON quotes. Agents are a beta resource, which explains the `beta:` prefix.